In a meditation app, custom scripts appear on screen word by word as Claude writes them. The team now wants 5,000 library scripts produced at the cheaper bulk rate, and a developer hopes editors can watch that text arrive live in the same viewer.

Live output is not on offer there. The Message Batches API, which runs Messages API requests asynchronously at 50% of standard prices, does not stream: a batch request can't set `stream`. The Anthropic Python SDK reflects this in the type used for each request's `params`, `MessageCreateParamsNonStreaming`.

```python
Request(
    custom_id="script-1",
    params=MessageCreateParamsNonStreaming(
        model="claude-opus-5-6",
        max_tokens=16000,
        messages=[{"role": "user", "content": "Write a five-minute breathing script"}]
    )
)
```

Editors see each script whole, after the batch's `processing_status` reaches `"ended"` and the app reads `client.messages.batches.results`.